Telling apart runtime failures of Claude Platform's web fetch tool is a matter of matching the cause to its code. If Claude tries to fetch more times than the maximum allowed, expect `max_uses_exceeded`. Going over the rate limit yields `too_many_requests`. An HTTP error while retrieving the page is reported as `url_not_accessible`. When the fault is internal, the code is `unavailable`. All four show up in the body of a successful (200) API response.